A progress callback in a Python SDK client for the Model Context Protocol (MCP) is an async function with the parameters `progress: float`, `total: float | None` and `message: str | None`. It handles progress updates from a running tool. Since `total` can be `None`, the function should test `if total is not None` before calculating a percentage and fall back to the raw `progress` value otherwise.

```python
async def print_progress_callback(
    progress: float, total: float | None, message: str | None
):
    if total is not None:
        percentage = (progress / total) * 100
        print(f"Progress: {progress}/{total} ({percentage:.1f}%)")
    else:
        print(f"Progress: {progress}")
```